**Checklist for reusing a Messages API web filter on an agent**

Before copying site restrictions from a Messages API request into Claude Managed Agents, which is in beta, check four things. Count the entries, because 64 per list is the ceiling. Strip any path, as in `example.com/*`, from domains meant for `web_fetch`. Rewrite non-ASCII names, since only ASCII is valid. Leave out `cache_control`, `citations`, and `max_uses`, which the agent toolset lacks. The field names need no change: both products call the lists `allowed_domains` and `blocked_domains`, and Managed Agents sets them on the toolset's `web_search` and `web_fetch` entries.